**Admin Briefing: Managing Claude's Explore Page for an Organization**

*Background.* Anthropic announced Explore on December 9, 2026, as a beta on web and desktop in the Claude apps. It lets people find artifacts (things like dashboards that a person makes by describing them to Claude) shared by coworkers, then use them or make their own version instead of starting from scratch.

*Default state.* The starting setting depends on the plan:

- On Team, Explore is on by default.
- On Enterprise, it stays off until an owner turns it on in organization settings.
- At launch it wasn't yet available to HIPAA-ready organizations.

*Where users find it.* Team and Enterprise users select Explore in the sidebar to reach their company's page. Anyone who doesn't see it should ask an owner to turn it on.

*How work gets onto the page.* A creator who is ready to share an artifact with the company makes sure "Show on Explore" is on.

*Featuring.* Admins can place the most useful artifacts at the top of the page, for instance the ones new hires should see first. Owners, admins and people they choose can also feature work that its creator didn't add. The exception is an artifact whose creator turned off "Show on Explore," which can't be featured that way.

*Removal.* Two kinds of people can take an artifact off the page. Any person can remove their own work, and owners can remove anything.

| Action | Who can do it |
|---|---|
| Turn Explore on for Enterprise | An owner |
| Feature work its creator didn't add | Owners, admins and people they choose |
| Take off one's own work | Anyone |
| Remove any work | Owners |